**Q: Is it correct that Thomson Reuters staff use Claude tools internally, including people who aren't engineers?**

Yes, that's correct. Anthropic's July 8, 2026 article on Thomson Reuters describes two kinds of internal use. Product, operations and business teams across the company use Claude Cowork for process automation and light prototyping. Employees also use Claude Code, for getting up to speed on code bases and for building long-running agents. CTO Joel Hron uses both himself: Claude Code gets him up to speed on a codebase he hasn't touched in months within minutes rather than a day, and with Claude Cowork he pressure-tests ideas from the perspective of a CFO or strategy officer.